**Q: I pulled an `org_workspace_policy_updated` event from the Compliance API and it has no `external_key` field. Is my response broken?**

Not necessarily. In `GET /v1/compliance/activities`, the activity type `org_workspace_policy_updated` (the `OrgWorkspacePolicyUpdated` object) records that an organization updated its Workspace Policy. The policy is described by four members: `external_key`, `human_review`, `safeguards_storage` and `transcripts_storage`. Each one is included only when the organization is enabled for it, so an organization that isn't enabled for `external_key` won't get that member in its records.

All four members are optional and nullable, so parse them defensively. They describe the policy as it stands after the update, which means you should read them as the new state rather than the old one.